**What pass marks would be reasonable for a support ticket router built on the Claude API?**

Anthropic's ticket routing guide offers two example thresholds, both measured over 100 tests:

* **Accuracy:** 95 percent. Accuracy here means that the intent Claude predicts for a ticket matches the actual intent recorded in the test case.
* **Cost per classification:** an average reduction of 50 percent compared with your current routing method. You calculate Claude's cost from the input and output tokens that each API call used.

The cost target is relative, so you need to know what your existing routing costs per ticket. Treat both figures as examples, since the thresholds that you adopt should reflect your own requirements.